Five targets and five variables make up the command that withdraws Anthropic's grants, and nothing else, from your Google Cloud bucket in the Enterprise Frontier Safeguards (EFS) beta. The variables repeat the most recent apply. An acceptable plan has no additions, no changes, and only `google_storage_bucket_iam_member` resources to destroy. After the Anthropic account team's confirmation that Anthropic no longer uses the bucket, run `terraform destroy`:

```bash
terraform destroy \
  -target=google_storage_bucket_iam_member.object \
  -target=google_storage_bucket_iam_member.list \
  -target=google_storage_bucket_iam_member.bucket \
  -target=google_storage_bucket_iam_member.review_object \
  -target=google_storage_bucket_iam_member.review_bucket \
  -var "project_id=acme-claude-storage" \
  -var "project_number=123456789012" \
  -var "organization_id=8a3f2c1e-5b7d-4e9a-a1c6-2f4e8d0b7c35" \
  -var "bucket_name=acme-claude-retention" \
  -var "region=us-east5"
```